# Worked example: reading Compliance API value errors

A developer calling the Claude Compliance API collects four HTTP 400 responses, all of type `invalid_request_error`. The parameter names are right, and the values are wrong.

**First response**

```text
activity_types[].0: Input is not one of the permitted values.
```

Validation messages generally give the parameter name, then the failed constraint. For an array parameter, the element's position follows the name, which is the `.0` here. That element is not a supported activity type and needs replacing. An unparseable date has the same layout without a position: `created_at.gte: Input should be a valid datetime or date, invalid character in year`.

**Second response**

```text
limit: Input should be less than or equal to 1000
```

The developer lowers `limit` to 1000 for this endpoint only. The figure is the maximum of the endpoint that replied, and every list endpoint defines its own range.

**Third response,** from `GET /v1/compliance/apps/sessions/local`, which lists sessions that run on users' machines:

```text
created_at.lt must be strictly after created_at.gte.
```

Both bounds were `2024-03-01T00:00:00Z`. Equal bounds pass only when `created_at.gte` is paired with `created_at.lte`. That pair fails with `created_at.lte must be at or after created_at.gte.` if the upper bound is earlier. The developer can move the upper bound later or omit a bound.

**Fourth response,** caused by a transcript request for a remote session, one that runs in the cloud:

```text
GET /v1/compliance/apps/sessions/remote/{session_id}/messages?tool_result_max_bytes=0
```

Zero is not accepted. `tool_result_max_bytes` and `tool_use_input_max_bytes` control truncation on both the remote and local transcript endpoints, and each takes a positive byte count or `-1` for the server maximum. The corrected request is:

```text
GET /v1/compliance/apps/sessions/remote/{session_id}/messages?tool_result_max_bytes=-1
```